A Smart Report, which analyzes an organization's Claude usage in aggregate, can cover everyone in the organization, selected directory groups, or the values of a directory attribute. To tell which kind of population a report used, read its `claude_insights_report_triggered` activity from the Compliance API endpoint `GET /v1/compliance/activities`. One optional field there holds `"whole_organization"`, `"groups"`, `"attribute"` or `"unspecified"`, and that field is `scope_kind`. Activities older than the field carry no value for it.